Grounding every answer, insight and recommendation in real customer context is the aim that one Claude marketplace listing states for its plugin. The context in question is live customer intelligence, and it includes customer sentiment, risk, engagement and insights. That intelligence comes from Staircase AI, a Gainsight product, and the plugin that carries it into Claude is called Gainsight (Staircase AI).